The grant-rfp-writer skill in Anthropic's small-business plugin shows Claude handling an unsupported figure or outcome with a placeholder instead of an invented number. In its made-up example, Claude writes:

```
[NEEDS DIRECTOR] Section 2 — need the exact annual served count and the
reading advancement figure with its source. The 2024 proposal said "over
400" with no citation; this solicitation asks for documented outcomes.
```

After the question has been answered, Claude writes the claim using the exact figure and cites where the figure came from.